**Side by side: copying the request or copying the IDs**

An agent designed in the Claude Console for Claude Managed Agents (beta) can reach a code base by two routes. They differ in what is copied and when it is available.

| | Copy the request | Copy the IDs |
| --- | --- | --- |
| What is copied | The API request equivalent to the configuration | The agent ID and the environment ID |
| When | Console shows it during configuration, to be copied once the result is satisfactory | After the agent works as expected |
| Use in code | Pasted into the developer's code | Referenced when creating sessions |

Both routes assume that the agent has been checked first. The fastest check of whether the system prompt and the chosen tools give the expected behavior is a test session in Console's inline session runner, which starts a session for the configured agent on the same page.

On the second route, both identifiers are needed. The Python SDK call below uses sample values, `agent_01J8XkN5uT3vHpLqRfWdY2` for the agent and `env_01K2mPsT7hNwR4jXuLvCqD8` for the environment:

```python
session = client.beta.sessions.create(
    agent="agent_01J8XkN5uT3vHpLqRfWdY2",
    environment_id="env_01K2mPsT7hNwR4jXuLvCqD8",
    title="My first session",
)
```

The method `sessions.create` sits under the `beta` namespace of the client. Console supplies the values of `agent` and `environment_id`, and `title` labels the new session, here as "My first session". The system prompt and tool choices do not appear in this call, which refers to the agent by its ID.